`client.messages.batches.create()` starts a Message Batch, the batch processing feature supported by the Anthropic Python SDK. Its `requests` argument is an array of objects with two keys apiece. `custom_id` is an identifier for that request, and `params` holds the same parameters that a standard Messages API request takes, such as `model`, `max_tokens` and `messages`.

```python
from anthropic import Anthropic

client = Anthropic()

client.messages.batches.create(
    requests=[
        {
            "custom_id": "my-first-request",
            "params": {
                "model": "claude-opus-5-6",
                "max_tokens": 1024,
                "messages": [{"role": "user", "content": "Hello, world"}],
            },
        },
    ]
)
```